**Before the first customer approves**

Sending a customer to approve an OAuth app, and later charging Claude API requests to that customer's Claude organization, depends on earlier configuration. Check that the app has a default workspace. Confirm that it has an operator service account, the identity under which the developer's back end sends requests that bill customers. Make sure client authentication is configured too. An app with those three items is set up for Linked billing, a Claude Platform feature in beta on the Claude API.